A `stop_reason` of `retries_exhausted` on `session.status_idle` reports that an error ended the agent's turn in Claude Managed Agents (beta). Two situations produce it: the retries ran out, or the error is of a kind that can't be retried, such as a billing failure. The stop reason describes the agent's turn only. A workflow run, the background execution of a multi-agent program that the agent wrote, might still be running at the moment this idle reaches your client.